Noor pays for Claude Code with an API key. Her main conversation has long pauses, so she wants its cache to live for an hour, but she sees no reason to pay the higher 1-hour write rate on requests made outside that conversation.

`ENABLE_PROMPT_CACHING_1H` is a single switch that requests a 1-hour prompt cache TTL (the lifetime of cached content) in place of the default 5 minutes. For a split choice, Claude Code has two other environment variables. `CLAUDE_CODE_PROMPT_CACHE_TTL` chooses the TTL for the main conversation, and `CLAUDE_CODE_SUBAGENT_PROMPT_CACHE_TTL` chooses it for requests outside the main conversation.

Both take precedence over `ENABLE_PROMPT_CACHING_1H`, so a leftover `ENABLE_PROMPT_CACHING_1H=1` in her profile does not override them. `FORCE_PROMPT_CACHING_5M=1` does override both and forces 5 minutes.